A firm's activities are covered by two tools, `get_activity` and `get_activities`, while its lists are covered by three: `get_list_entries`, `get_list` and `list_lists`. These five tools are part of what Metal provides in its Claude marketplace listing on claude.com, next to its tools for companies, deals, documents, people and workflows.